The finance chief of a portfolio company reports that yearly subscription revenue ended higher than it started, and a board member from the sponsoring fund asks how much came from new customers and how much leaked away. The unit-economics skill in the private-equity plugin of Anthropic's anthropics/financial-services repository answers with an ARR bridge, where ARR is annual recurring revenue. The bridge runs in this order:

Beginning ARR → New → Expansion → Contraction → Churn → Ending ARR

New and Expansion show what was added, while Contraction and Churn show what was lost, so the board member sees each movement between the opening and closing figures. The skill also tells Claude to differentiate between contracted ARR and actual recognized revenue, so a figure for signed contracts is not presented as revenue the company has recognized.